**I entered a colleague's address in the Primary Owner email field when adding a Claude for Government organization, but he says no invite arrived. Is something broken?**

Nothing is broken: no invitation is sent. In Claude for Government, the **Primary Owner email (optional)** field creates an account for the organization's first Primary Owner, and it's up to you as tenant administrator to tell that person where to sign in.

Two conditions apply to this field. Use it only for someone who doesn't have an account in your tenant yet, and the address must be on one of your tenant's verified domains.